A later install can move a project onto the newest Anthropic SDK, which sends API version `2026-10-21` by default. For an application that calls Claude models numbered 4.6 or lower on Amazon Bedrock through the SDK, that change can lead to 400 errors, since those models don't support the version on Bedrock. The safeguard is to hold the SDK at the release currently in use, or at the last major version before `2026-10-21`, and to pin the SDK version at the place of installation.